**Q: Claude always checks with me before it sends an email or edits a file through the Microsoft 365 connector, right?**

Not always. In some settings, such as **Auto**, Claude can send mail and change files through the Microsoft 365 connector without asking you first. A request to email a colleague or update a OneDrive file could be carried out with no confirmation step.

If you want to approve each change yourself, set up approval of changes in Microsoft 365 before you start using the connector. This matters wherever Claude is able to write: with a personal Microsoft account on a Free, Pro, Max, or Ultra plan, or with a work or school account whose organization has write actions turned on.